Claude Opus 4.7 entered a deprecation period for fast mode on June 25, 2026, and removal was set for July 24, 2026. After that date, Claude API requests combining the model ID `claude-opus-4-7` with the setting below would return an error:

```
speed: "fast"
```

Anthropic directed developers to migrate to fast mode for Claude Opus 4.8.